Adding a trailing-slash redirect to the web server looked harmless to a developer at a furniture-repair scheduling service. The rule also matched the path that receives Claude's traces, and export stopped completely.

The Claude API disables an OpenTelemetry destination, the OTLP endpoint registered to receive its spans, in two cases: the endpoint sends a `3xx` redirect, or all deliveries fail for 24 hours. The new rule triggered the first one. The API doesn't follow redirects, so the destination needs the URL that the redirect points to, or the rule has to be removed.

The gap in the traces is permanent. While a destination is disabled, the API drops the spans meant for it, and enabling it again doesn't send them. In the Claude Console, hovering over **Disabled** in the **Delivery** column shows the reason.